`budget` is the cost cap on a session in the Claude Managed Agents beta, with its amount given in cents ("500" is $5). For a session that has one, UpdateSession (`POST /v1/sessions/{session_id}`) can move the cap higher or lower. One limit governs the change: the new value must exceed the list cost that the session has already consumed.